Claude Managed Agents (beta, `managed-agents-2026-04-01`) includes multiagent sessions, in which a coordinator agent passes work to subagents that each run in a separate thread with its own context. Three kinds of work suit this setup well. The first is research across several sources carried out in parallel. The second is heavy reading that would otherwise fill the coordinator's context window, since only each subagent's report comes back. The third is a team of specialists, each given a narrow prompt and a small tool set, in place of a single agent loaded with every tool.